**Do I need to list every host Claude Tag might call before we launch?**

*I'm setting up Claude Tag for our Slack workspace and trying to guess every API hostname the team could need. Is there a better way?*

You don't have to guess them all. Claude Tag runs channel work in a sandbox, and Agent Proxy sits at that sandbox's network boundary deciding which requests go out. If the proxy stops a request because nothing allows the destination, Claude reports the block in the Slack thread and tells you which host it was. An admin then adds that hostname as a domain entry, which allows it with no credential attached, and you retry the request. A host that needs a credential belongs in a connector instead.